The transcript fetcher for a brewery group's internal portal was handed the most powerful-looking secret in the vault, and each request for a staff conversation is refused with 403 Forbidden. The secret starts with `sk-ant-admin01-`.

That prefix marks an Admin API key. The Compliance API session endpoints reject Admin API keys in both families, so switching from `/v1/compliance/apps/sessions/local` (sessions on users' machines) to `/v1/compliance/apps/sessions/remote` (sessions in the cloud) produces the same refusal.

The fix is a different credential: a Compliance Access Key that carries the `read:compliance_user_data` scope. The developer should replace the Admin API key in the fetcher's configuration with that key. The organization must also be a Claude Enterprise organization, since no other organizations have access to these endpoints.